**Which request setting gives me a streamed summary of Claude's thinking?**

*Messages API, Python SDK. Is `display` a top-level argument?*

No, `display` sits inside the `thinking` field. Give it the value `"summarized"` to have a summary of Claude's reasoning streamed before the answer. Paired with adaptive thinking, where Claude may think or skip thinking, a request to Claude Opus 5.6 looks like this:

```python
client = anthropic.Anthropic()

with client.messages.stream(
    model="claude-opus-5-6",
    max_tokens=16000,
    thinking={"type": "adaptive", "display": "summarized"},
    messages=[{"role": "user", "content": "Is 25% off or a $15 coupon better on $120?"}],
) as stream:
    for event in stream:
        print(event.type)
```

The summary text then reaches you in `thinking_delta` events.